**Worked example: draining a backlog with MCP `events/poll`**

This example follows the MCP Events extension as accepted in SEP-3415 (Final, created 2026-10-05); later protocol changes appear in the current specification. A client watches `email.received` with `maxEvents` set to 50. The cursor values are illustrative.

**First poll.** The client has no saved position, so it sends `cursor: null`, meaning "start from now". The server returns no events and a fresh cursor:

```json
{
  "resultType": "complete",
  "events": [],
  "cursor": "historyId_99840",
  "truncated": false,
  "hasMore": false,
  "nextPollMs": 30000
}
```

All six response fields are visible here. An empty `events` array says that nothing happened, which is the common outcome and should be cheap. The client stores the opaque cursor unchanged. Because `hasMore` is `false`, it waits `nextPollMs`, 30000 ms, before asking again.

**A burst.** Suppose 120 matching emails arrive. The next poll passes the stored cursor back. More events exist than the cap allows, so the server returns a partial batch of 50 occurrences, each with `eventId`, `name`, `timestamp` and `data`. It also returns an intermediate cursor and `hasMore: true`.

**Draining.** With `hasMore: true`, the client SHOULD poll again at once using the updated cursor and ignore `nextPollMs`. That poll yields 50 more events, another intermediate cursor and `hasMore: true` again.

**Caught up.** The following poll returns the remaining 20 events with `hasMore: false`. The backlog is gone, and the client goes back to waiting `nextPollMs` between polls.

Had the client left `maxEvents` out, the server's own default would have set the cap.